**Bundling agents, hooks, and servers together in Claude Code**

A developer who has written a few skills and now wants to ship an agent, a hook, an MCP server, or an LSP server with them can put everything in one package. User configuration, meaning options declared through `userConfig`, can go in the same package. In Claude Code that package is called a plugin. Skills sit in `skills/`, agents in `agents/`, hooks in `hooks/hooks.json`, and MCP config in `.mcp.json`, all under the plugin's own directory, which is known as the plugin root.